**Q: Did anything change for Claude Startups members in early October 2026? I heard the benefits grew.**

Yes. On October 6, 2026, Anthropic's Claude changelog announced that Claude Startups had expanded its member benefits. The announcement named four things members can get: a free year of the Claude Team plan, API credit, partner offers, and office hours. The office hours are virtual sessions with Anthropic's Applied AI team, and the partner offers come through the new Claude Startup Stack. A week later, on October 13, 2026, Anthropic added an update saying the current cohort was full and that it was not accepting new applications at that time.